**Worked example: preparing a Claude Console organization for SSO alongside a Team plan**

A software company has a Claude Team plan with a verified domain and a separate Claude Console organization. It wants single sign-on (SSO) to cover both.

The administrator, Priya, begins by trying platform.claude.com/settings/identity. The page doesn't open, so the Console organization still needs linking to the Team plan's parent organization, the entity that stores SSO settings shared among organizations. Merging is a prerequisite step to finish before SSO setup. Console organizations can't initiate a merge, so an Owner on the Team plan sends the invitation from claude.ai, and the proposal is approved within the 14-day limit.

With the merge done, the Console organization gains the Identity and access section. Priya returns to the same address, goes to the Domains section and clicks "Domain memberships" to see how the verified domain is used across Claude organizations. She downloads the details as CSV, though JSON is also offered.

Next she chooses a provisioning method, meaning the way users are added to the organization. SCIM is unavailable here, because Team plans don't offer it and a Console organization merged with a Team plan's parent organization doesn't get it either. That leaves invite only or JIT, and she picks JIT. Implementing SSO and provisioning features together is recommended when possible, so she puts both on the same date.

Before enabling SSO, Priya sets aside time to test, to communicate the change to employees and to plan the transition. She then proceeds to the SSO setup itself.